At an online furniture retailer, a finance-tools developer pastes Claude figures into a spreadsheet at the end of each month. The retailer has a Claude Console (Claude Platform) organization behind its product-description generator and a Claude Enterprise (claude.ai) organization for office staff. He wants both sets of numbers pulled automatically.

Usage and cost reports are available to both organization types through the Usage and Cost Analytics API. That makes it the common choice for a report spanning the two organizations. Each organization is still queried with its own credential, because Claude Console and Claude Enterprise authenticate with different Admin API keys.

The Enterprise organization has a second route: it can also get usage and cost reports through the Claude Enterprise Analytics API. For the Console organization, the route to these reports is the Usage and Cost Analytics API.